**Two checks before closing an async call in the message history**

When an application stops an async tool call on the Claude API, it should inspect the end of `messages`. First, has Claude responded since the call's last result? If not, overwrite that result, and carry over its output if it was a progress update. Second, does Claude's last response contain an unanswered `tool_use` block? Its answer goes in the same message, and for a held wait call (a `wait` call the application has not yet answered) the text is `A result arrived.` Both checks apply when adding the call's `failed` result.